**Our monorepo has a CLAUDE.md in each package. I assumed the Claude Agent SDK reads every one of them up front. True?**

Only some of them load up front, and the direction from your working directory decides which. With `"project"` included in `settingSources` (`setting_sources` in Python), the Claude Agent SDK reads `CLAUDE.md` files in directories above `cwd` at session start. Files in subdirectories of `cwd` load on demand instead.

Suppose `cwd` is the repository root. A file at `packages/api/CLAUDE.md` is then a child-directory file and loads on demand. If you point `cwd` at `packages/api`, the repository root becomes a parent directory, so its `CLAUDE.md` is in context from the beginning of the session.